**Before I let staff use Numbers Game – Square with Claude: my understanding is that nothing gets changed in a client's Square account without someone approving it. Correct?**

Correct. In the Numbers Game – Square plugin, listed in the Claude marketplace as NumbersGame MCP Square, changes inside Square are always shown as a preview first and happen only after the user confirms. This applies to creating a customer or invoice, cancelling an invoice, and starting, changing or cancelling a subscription. There are also two cases in which no change is possible at all: a firm viewer cannot change anything, and neither can a company that is set to read-only.